The maker of a board-game inventory app guesses at Claude token usage from each photo's file size in kilobytes, and the estimates never match the real counts.

Pixel dimensions set the cost. Claude divides an image into patches of 28×28 pixels, each called a visual token, so the count is `⌈width / 28⌉ × ⌈height / 28⌉`, with both divisions rounded up. In Python:

```python
import math

def visual_tokens(width, height):
    return math.ceil(width / 28) * math.ceil(height / 28)

visual_tokens(200, 200)    # 64
visual_tokens(1000, 1000)  # 1296
visual_tokens(1092, 1092)  # 1521
```

A 200x200 px thumbnail costs 64 tokens, a 1000x1000 px box photo 1,296, and a 1092x1092 px one 1,521. None of these three sizes is resized on either resolution tier: high-resolution (Claude 4.7 and later models) or standard (all other models). An image beyond a model's limits is downscaled before processing, which caps its token cost.